An optimized Agent Skill description often runs from a few sentences to a short paragraph, and it does not have to be squeezed onto a single line of `SKILL.md`. The text can be laid out as indented lines under the field name by opening with `description: >`, which is YAML's `>` block syntax. A CSV analysis skill's frontmatter entry begins this way:

```yaml
description: >
  Analyze CSV and tabular data files — compute summary statistics,
  add derived columns, generate charts, and clean messy data. Use this
```

Its remaining lines carry on at the same indentation.